**VS Code extension, desktop app and Claude Code CLI sessions**

The Claude Code VS Code extension shares the conversation history of the Claude Code CLI. The desktop app has a related ability: it can resume a CLI session. A session here means a saved Claude Code conversation tied to a project directory and stored locally, so work that began in the terminal can be reached from either of these two interfaces.